Completeness, the second best practice in the reconciliation skill of Anthropic's finance plugin, concerns which accounts get reconciled and how often. It says all balance sheet accounts should be reconciled on a defined frequency. The skill ties that frequency to materiality: material accounts are reconciled monthly, and immaterial accounts are reconciled quarterly. Every balance sheet account therefore has a schedule, including the immaterial ones.